**Two ways to improve a Claude Cowork vendor review draft**

The first technique is an example to match: drop a memo you like into the working folder, the folder Claude reads from, and Claude matches its structure and voice. The second is an uncertainty flag: add "flag anything you're not confident about" to the prompt. With that line included, you know where to look first when you review the draft of the vendor risk memo.